**`disableRemotePreviewScripts` managed setting**

`disableRemotePreviewScripts` is a managed setting that, when `true`, stops HTML previews in SSH and WSL sessions of Claude Desktop's Code tab from running scripts.

```json
{
  "disableRemotePreviewScripts": true
}
```

It applies to the Browser pane on Claude Desktop v5.1231.0 or later and to the **Files** pane on v7.37095.0 or later. Browsing external sites remains possible for users. The setting doesn't reach exported files: once a user exports a file and opens it in a browser, the file's scripts run there regardless.